Before her hospital joins a catheter study, a vascular surgeon wants the protocol to show what has happened to patients treated with comparable products, both in journals and in routine use.

The clinical-trial-protocol skill, included in Anthropic's healthcare plugin, gives that evidence a place: part C4 of the Device Background, titled Clinical Experience with Predicate/Similar Devices and targeted at 40 lines. A predicate is the device to which a new one claims substantial equivalence. Claude is told to cite 3-5 published studies of the predicate from the skill's Step 1 research and to add real-world experience from registry data and post-market surveillance.

The part also reports efficacy outcomes and the safety profile, along with adverse event rates and device complications from the predicate. It ends with the gaps in evidence that the new study addresses, which tells the surgeon what the existing record leaves unanswered.